`/heuristic-audit` is the name suggested for a custom skill that a Claude Cowork user makes from a competitive teardown task. The user first tells Claude their own rules, such as a severity scale and steal/avoid framing (how patterns worth stealing and patterns to avoid are presented), and then sends:

```
Make what we've done in this task so far into a skill called /heuristic-audit.
```

The user should review the skill and save it if Claude hasn't already. From then on it runs with those standards.